A business analyst has been handed a zip of an old scheduling application and asked to kick off its modernization. She does not know whether the archive is complete or whether it even compiles.

In the Code Modernization plugin for Claude Code, step 1 checks whether the environment is ready:

```
modernize-preflight <name> [target-stack] [--source <path>]
```

It proves that a build works on this code and finds missing source files. It also asks five questions only a person can answer: is this the whole system or a slice, can it build and test here, is there custom build tooling, has anyone tried before, and is anything off limits. The analyst probably cannot answer these alone. The plugin's README advises bringing an engineer for the first questions, because a few steps need someone who knows how the system is built and run.